Claude Desktop's Code tab can start without a Claude apps gateway policy's `code` settings even though everything else is right: the policy carries a `desktop` key, Desktop is at 2.9939.2 or newer, the machine's Claude Code managed settings name the gateway, and the connection is HTTPS on a private network. In that situation, inspect any proxy sitting in front of the gateway. The settings go missing when the proxy itself returns a 404 for `/managed/settings`.